**`/usage` in Claude Code**

`/usage` is a Claude Code slash command that shows what the current session has used. The session's token total appears on its screen, and the remaining contents differ depending on your plan. It reports only the session you are in, so comparing several runs means checking it in each one and writing the numbers down yourself.

```text
/usage
```